**Q: I think one of our self-hosted Claude Code sessions got compromised. My instinct is to kill the runner immediately. Is that the right first move?**

Not yet. Revoke the session first. Open the **Activity** tab, find the suspect session, and select **Revoke token** in its menu. Do this before you stop its runner and before you revoke the environment secret, which is the credential that can register runners and pick up queued sessions. Once the token is revoked, no runner can resume that session. Replacing the environment secret comes after that step. This order applies to Claude Code self-hosted environments, in public beta on Team and Enterprise plans, where cloud sessions run on runners in your own network.